Sofia's desktop agent for data analysts already lets the model read files in the project. She has sketched a loader service for bringing in task instructions on demand and wonders whether she has to build it before shipping.

She doesn't. Agent Skills can be loaded through file-read activation, which needs no special infrastructure. The skill catalog shown to the model lists the path of each skill's `SKILL.md` file, such as `/home/user/project/.agents/skills/data-analysis/SKILL.md`. When the model decides a skill is relevant, it calls its standard file-read tool with that path and receives the file content as a tool result. The agent's existing file-reading capability is sufficient, which makes this the simplest approach when the model has file access. A model that can't read files directly needs a dedicated activation tool instead.